# The Claude Agent SDK Recipes in claude-cookbooks

Anthropic's claude-cookbooks repository on GitHub has a directory named `claude_agent_sdk`, whose README is titled "Building Powerful Agents with the Claude Agent SDK". It collects recipes, written as notebooks, for building agents with the Claude Agent SDK. Their range runs from core SDK fundamentals through multi-agent orchestration to production deployment.

The recipes are not written for complete newcomers, since they assume some familiarity with Claude Code. The README describes the ideal reader as someone who already uses Claude Code for coding tasks and wants to apply its agentic power to work beyond software engineering.

The opening recipes form the foundations sequence, in which each recipe builds on the one before it. Five themes run through the sequence:

1. Core fundamentals of the Python SDK, namely `query()` and the `ClaudeSDKClient` and `ClaudeAgentOptions` interfaces.
2. Patterns of tool usage, beginning with basic WebSearch and reaching complex MCP server integration.
3. Multi-agent orchestration, in which specialized subagents are coordinated.
4. Enterprise features, using hooks for compliance tracking and audit trails.
5. Integration with external systems through the Model Context Protocol (MCP).

The starting point is recipe 00, "The One-Liner Research Agent". In a few lines of code it builds an agent that gathers and synthesizes information autonomously. Along the way it introduces basic agent loops with `query()` and async iteration, the WebSearch tool for autonomous research, and the Read tool for multimodal capabilities. It also shows how `ClaudeSDKClient` manages conversation context and how system prompts specialize an agent. Its companion code is in `research_agent/`.